**Q: I removed my `anthropic_compliance_settings` block and let Terraform destroy the resource, expecting the Compliance API to turn off. It's still on. What happened?**

That is the expected behavior in the Anthropic Terraform provider. Destroying the `anthropic_compliance_settings` resource removes it from the Terraform state, but it does not change the setting in the API. A Compliance API that was on before the destroy stays on afterward.

Turning it off takes an explicit change, made in a particular order. First set the argument below and apply it while the resource is still in your configuration:

```terraform
state = { disabled = {} }
```

Remove the resource only after that apply. Keep in mind that turning the Compliance API off stops activity recording, and missed events can't be recovered.